If a Zoom Video SDK Android app fails to join immediately, suspect a token that is invalid or expired, or mismatched session fields. Stuck media state suggests a problem with listener binding or order, or a permission or device problem. Behavior that turns inconsistent after an update indicates that the wrapper and native SDK versions do not match. These symptom-to-cause mappings are the fast decision tree of the Video SDK Android 5-Minute Preflight Runbook, included in the partner-built Zoom plugin in Anthropic's `anthropics/knowledge-work-plugins` repository.